`search_clinical_trials` is a tool of the clinical trials MCP server, which Anthropic's clinical-trial-protocol-skill (anthropics/healthcare repository) requires. It searches by `condition` (a disease or condition), `intervention` (a drug, device or treatment), `sponsor` (a sponsor or collaborator name) and `location` (a city, state or country). Its `status` parameter is "recruiting" by default and also accepts "active", "completed" and "all". Its `phase` parameter takes "1", "2", "3", "4" or "early_phase1". `max_results` defaults to 25 and has a maximum of 100.